Looking up a vault credential, reading a memory version or fetching an environment can return 403 from sandbox code once the staged rollout from December 14, 2026 reaches that sandbox. Archiving a vault or credential, reading a vault, memory store or memory, and other agent, session, environment or deployment requests can meet the same status. The common cause is a key that another organization owns, rather than the session's organization, used from a `limited` cloud sandbox in Claude Managed Agents (beta).